**Q: My handler checks that every path stays inside `/memories`. But `/memories` itself passes that check. Should Claude be able to wipe or rename the whole thing?**

No, add a separate check for the root. With the Claude API memory tool (`memory_20250818`), the tool description tells Claude that it cannot delete or rename the `/memories` directory itself. Your application runs the actual operations, so your handler should enforce that rule in two places:

- Reject a `delete` command whose `path` is the memory root.
- Reject a `rename` command whose `old_path` is the memory root.

The `delete` check matters because that command removes directories recursively, and allowing it on the root would erase every stored memory file. Directories beneath `/memories` can still be deleted and renamed. To report a rejection, return a `tool_result` with your message in `content` and `is_error` set to `true`.